**Computer use fails with a 400 after switching models**

A computer use agent that worked on Claude Opus 5 can start getting 400 errors once its model becomes `claude-fable-5-2`. If it runs anywhere except Amazon Bedrock, check which tool it declares: Claude Fable 5.2 rejects the older `computer_20251124` tool outside Bedrock. The repair has two parts, which are to revise the agent loop so it works with the computer use toolset and to declare that toolset, `computer_toolset_20260801`.